A reviewer is looking at a pull request that adds one new claims check, and he wants to know which other files the author should have edited. The repository is Anthropic's anthropics/healthcare, and the change is a new detector file in its fraud-detection skill.

Most of the wiring needs no edit. `registry.js` auto-discovers detector files, and SCHEME, LINKS, NEEDS_JUDGMENT and COVERED_SCHEMES derive automatically. `screen.js` writes the detector roster into the `referrals.index.json` meta for the sandboxed workflows.

Only three places take manual changes:

- ROW_SPECS in `source-row.js`, and only if the detector has a citable reference-table row
- the grid in `ARCHITECTURE.html`
- a table row in `REFERENCE-DATA.md`

A detector with no citable reference-table row therefore needs just the last two edits beside its own file.